Flat publication is how SEP-2640, the MCP Skills Extension created on 2026-04-23, handles nested skills, which are Agent Skills located in a descendant directory of another skill. A nested skill is published like any other: through its own entry in `skills/list`, the method that enumerates a server's skills, or by explicit reference. Its entry is an ordinary one whose `uri` happens to share a path prefix with the enclosing skill's. Nothing in the listing marks nesting.